# Retrospective: four applies to one working bucket

This review covers our setup of customer-owned storage for Enterprise Frontier Safeguards (beta) on Claude Platform. We used Anthropic's Terraform file to create a Google Cloud Storage bucket, its key, and its grants in a new project.

**Region.** We picked `us-east5`, which Anthropic recommends because it reads and writes the bucket from there. Other regions in the **Google Cloud region** list of the Claude Console's **Connect storage** dialog are permitted but can affect network transfer costs. The choice governs only where Google Cloud stores the objects. It changes neither where model inference runs nor where Anthropic processes data.

**First apply.** Google Cloud refused the bucket. In a new project, a refused bucket or grant calls for a 10-minute wait and another apply, so we waited.

**Second apply.** A grant to an Anthropic account was refused. We allowed the accounts and reran, which is also the fix for a refused grant to Cloud Storage. Had an organization policy refused the key or the bucket, we would have checked our other policies first.

**Third apply.** The plan said a grant "is tainted, so must be replaced." We didn't apply it. The grant wasn't in Google Cloud, so we ran `terraform state rm` with its address. For a grant that is there, the command is `terraform untaint`.

**Fourth apply.** It succeeded.

**Kept for next time.** "Instance cannot be destroyed." or "organization_id differs from the value that Terraform's state keeps" means passing the first apply's values. If that first `organization_id` was wrong, change nothing and contact the Anthropic account team. A failure without a specific fix gets another apply from the same folder with the same values.